**Q: What does typing `/config` do when I'm using Claude Code in the browser?**

At claude.ai/code, the `/config` command opens **Settings > Code**. Keep in mind that a Claude Code cloud session runs in a cloud environment on a fresh clone of your repository, and it doesn't read your own `~/.claude/settings.json` or `.claude/settings.local.json`. If your goal is to change a setting for a cloud session, the route is to set an environment variable on the cloud environment. Where the session reads your repository's shared settings file, `.claude/settings.json`, you have the alternative of committing the key to that file.